With a grant deadline near, a nonprofit director asks Claude to help draft a proposal and isn't sure she wants a multi-step process. Anthropic's doc-coauthoring skill, found in the anthropics/skills repository on GitHub, leaves that decision with her. It tells Claude to offer the workflow rather than impose it.

The offer has a set shape. Claude explains the three stages, Context Gathering, Refinement & Structure, and Reader Testing. It adds that the approach helps ensure the doc works well when others read it, including when they paste it into Claude. Then it asks whether she wants to try the workflow or prefers to work freeform. If she declines, the skill directs Claude to work freeform. If she accepts, it proceeds to Stage 1, Context Gathering.